The Restream plugin for Claude lists four tools for working with video clips:

```
create_user_clips_project
get_user_clips_project_details
list_user_clips_projects
create_user_clip_download
```

Three of these names refer to clips projects, with one tool to create a project, one to get its details and one to list projects. The remaining tool creates a clip download. The plugin's marketplace listing says clips can come from event recordings, stored videos or public video URLs.